**Subagent (Claude Cowork plugins)**

A subagent is a purpose-built helper that a skill can spin up to handle one part of the work in its own context. Claude Cowork plugins, which are packaged sets of skills built around a job, can include subagents alongside their skills and connectors. Typical examples are a research subagent for a research step and a drafting subagent for a drafting step.